`/claude-api migrate`, the model migration subcommand of the `claude-api` Agent Skill, asks before it edits whenever the scope is unclear. A prompt that names only the target model is one such case. The developer then chooses among three options: the entire working directory, a subdirectory, or a list of files. Code written for the Messages API and code written for Claude Managed Agents (beta) get the same question.